`CallToolResultResponse` is the successful response that a server sends for a `tools/call` request, the client's invocation of a tool, in Model Context Protocol (MCP) version 2026-07-28. It has three fields: `jsonrpc`, set to `"2.0"`; `id`, a `RequestId`; and `result`. The `result` field is a union of two types, so it holds either an `InputRequiredResult` or a `CallToolResult`.

```ts
interface CallToolResultResponse {
  jsonrpc: "2.0";
  id: RequestId;
  result: InputRequiredResult | CallToolResult;
}
```